`content_scan.reason`, a field on plugins, became an enum in version 2.22.0 of the Anthropic Go SDK, released on 2026-12-14. Its values switched from kebab-case (words joined by hyphens) to snake_case (words joined by underscores), so `credential-exposure` turned into `credential_exposure`. Code that still compares against the old strings stops matching and raises no error.